A successful lookup of one Claude model brings back, in the example response, naming fields (`id`, `display_name`, `line`), date fields (`created_at`, `deprecated_at`, `retires_at`), token fields (`max_input_tokens`, `max_tokens`), a `lifecycle` value, a nested `capabilities` object, and `"type": "model"`. All of these sit at the top level of the JSON body. The object carrying them is a `ModelInfo`, the return type of the Claude Models API endpoint Get a Model, `GET /v1/models/{model_id}`.